Images, uploads and other files for an app can live in storage buckets that Claude creates, and Claude can share files through a public link. The tools for working with buckets are `ample_bucket_create`, `ample_bucket_put`, `ample_bucket_publish`, `ample_bucket_get`, `ample_bucket_list`, `ample_bucket_credentials` and `ample_bucket_delete`. All seven come with Ample Computer, the hosting plugin listed in the Claude marketplace.